`REVIEW.md` belongs on a repository's default branch, and that branch should be protected. This is the recommended setup for Code Review, the Claude Code service that reviews pull requests and takes review-only instructions from that file. On the default branch, protection means either a classic branch protection rule or a qualifying ruleset. With it in place, reviews honor root-file instructions that lower severity, exclude paths, files or classes of issue, and cap nit comments.